Sales teams that lose deals to the same few rivals often have the reasons spread across hundreds of CRM deal notes. Claude can go through that volume of notes, surface the themes that repeat within minutes, and gather the results in a single place. The output is a dashboard spanning several competitors, where each rival gets its own reference card with suggested wording for calls, scripts for handling objections and strategies for positioning the product. Those cards are called battlecards, and the full set that Claude assembles is a battlecard library.